Keep working, end the turn, or check on progress: all three are possible for the agent that a Claude Managed Agents (beta) session runs while a multi-agent program it started is still going. The reason is that the server executes the program in the background. A single session can also hold several such executions open simultaneously. Each of them is a workflow run, and the agent-written program behind it is a workflow.